A genealogy app lets members drop in links to digitized parish registers and cemetery listings. Its developer wrote a small downloader that grabs each page, strips the markup and pastes the text into the prompt, and keeping that script working has become a chore.

Claude Platform's web fetch tool takes over this job. It is a stable feature that lets Claude retrieve the full content of specified webpages and PDF documents, so live web content becomes part of Claude's context. With the Python SDK, the Messages API request lists the tool and the link goes in the user message:

```python
client = anthropic.Anthropic()

response = client.messages.create(
    model="claude-opus-5-6",
    max_tokens=4096,
    messages=[
        {
            "role": "user",
            "content": "List the surnames recorded at https://example.com/register",
        }
    ],
    tools=[{"type": "web_fetch_20260318", "name": "web_fetch"}],
)
```

Websites dynamically rendered with JavaScript are not currently supported. The tool also carries data exfiltration risks where untrusted input sits beside sensitive data.